Wen, a student building her first web app, is used to letting the shell fill in the current commit for her. Looking at how automated review comments point to code, she asks why they don't do the same.

The `/code-review` command of the code-review plugin (in anthropics/claude-plugins-official) rules that shortcut out. It requires the full git sha, the complete commit identifier, in every code link inside an inline comment. A link written with a shell command will not work:

```
https://github.com/owner/repo/blob/$(git rev-parse HEAD)/foo/bar
```

The comment is rendered directly in Markdown, so the command in the link is never turned into a commit identifier. Claude is told to write the whole sha out, as in the command's example:

```
https://github.com/anthropics/claude-code/blob/c21d3c10bc8e898b7ac1a2d745bdc9bc4e423afe/package.json#L10-L15
```